**Q: Somebody mentioned "Covered Models" in a meeting about Claude on Microsoft Foundry. What's different about them, retention-wise?**

Covered Models are a group of models with their own retention requirement. On Microsoft Foundry they require 30-day data retention unless you qualify to use them with zero data retention.

Don't take legacy zero data retention (Legacy ZDR) on your Azure subscription as proof that you qualify. Even when the subscription has Legacy ZDR, ask your Anthropic account team whether you can use Covered Models with zero data retention. If you don't qualify, the 30-day retention requirement holds for those models.